Auto is a permission mode in Claude Code Desktop, the Code tab of the Claude desktop app. A permission mode determines how much Claude can do without asking for approval. In Auto, a classifier reviews Claude's actions in the background and blocks the risky ones instead of asking you about them. File changes are applied, and an indicator such as `+12 -1` lets you review them in the diff view. The Code tab is offered on Pro, Max, Ultra, Team, and Enterprise subscriptions.